**Does Claude Code load all of its self-written notes every time?**

Not necessarily, because two limits apply. Those notes are called auto memory, the learnings that Claude records from your corrections and preferences. First, they load only into sessions where auto memory is turned on. Second, the amount loaded is capped at the first 200 lines or 25KB of the file `MEMORY.md`, so content beyond that point is not part of what gets loaded. CLAUDE.md files, the instructions that you write yourself, behave differently: Claude Code loads them into every session. A rule you want Claude to hold each time, such as a build command, therefore belongs in a CLAUDE.md file.